# How `earlierNames` links the server values file to sandbox values files

Kubernetes deployments of self-hosted Claude Managed Agents that were first installed at release 0.15.0 or earlier began with the name `cma-onprem`, which later releases replaced with `cma-server`. One line in the server values file keeps the original object names in place through every upgrade:

```yaml
earlierNames: true
```

With this line, the server's Deployment and Service are called `cma-onprem`. The migration Job is `cma-onprem-migrate`, and the Job for each environment is `cma-onprem-environment-<name>`. Documented commands use `cma-server`, `cma-server-migrate`, and `cma-server-environment-<name>` for these objects, so the operator swaps in the earlier names. Two names are unaffected by the setting: the namespace `cma-server` and the image `cma-server-image`.

The choice also reaches the sandbox values files. On these deployments, every sandbox values file with `egress.mode: gateway` must name the server's two Services, and `helm upgrade` fails if it doesn't. The correct names depend on the server setting. For `earlierNames: true`, add:

```yaml
egress:
  gateway:
    serverService: cma-onprem
    serverEgressService: cma-onprem-egress
```

For `earlierNames: false`, the same keys take the later names:

```yaml
egress:
  gateway:
    serverService: cma-server
    serverEgressService: cma-server-egress
```

The requirement holds per file, so a deployment with several sandbox values files in gateway mode adds the block to each of them.